# Code review: two new Claude Code skills

**Skill 1: `.claude/skills/deploy/SKILL.md`, as submitted**

```yaml
---
name: deploy
description: Deploy the application to production
---

Deploy $ARGUMENTS to production:

1. Run the test suite
2. Build the application
3. Push to the deployment target
4. Verify the deployment succeeded
```

The steps are fine, but the frontmatter lets Claude invoke this skill on its own. Deploying has side effects, and a person should choose when it happens. The same reasoning covers skills like `/commit` and `/send-slack-message`. Please change the frontmatter to:

```yaml
---
name: deploy
description: Deploy the application to production
disable-model-invocation: true
---
```

With that field, users can still run `/deploy`. If Claude attempts the skill when the user's message doesn't contain `/deploy` as a separate word with no punctuation attached, Claude Code blocks the call.

**Skill 2: `legacy-system-context`**

This skill explains how our old system works. That is background knowledge for Claude to draw on when relevant, and nobody has a reason to type `/legacy-system-context` as a command. Add `user-invocable: false` to the frontmatter so that only Claude can invoke it.

The directory also holds `reference.md` and `examples.md`, yet `SKILL.md` never mentions them. Claude learns what a supporting file contains, and when to load it, from references in `SKILL.md`. Please add this block:

```markdown
## Additional resources

- For complete API details, see [reference.md](reference.md)
- For usage examples, see [examples.md](examples.md)
```

Both skills can merge once these three changes are in.